An event planner watches her agent research venues in Lisbon. First she thinks of a small addition, that parking should be noted. Minutes later the client calls to move the whole conference to Porto.

Claude Managed Agents handles these two cases differently. For the parking note she can steer the running session by sending a `user.message` mid-run. The agent may pick it up at the next turn boundary, so the current work is not cut off and the note may not take effect immediately.

The change of city makes the current work pointless, so she interrupts and redirects. She sends `user.interrupt`, which stops the agent mid-execution, and then a `user.message` with the new instructions about Porto. The order is interrupt first, message second.